About 30% less call-center handling time and a rise of roughly 35% in client satisfaction are the two results that a Claude customer case study reports for a South African bank's call system. That system identifies the probable reason for a client's call before anyone answers, using Claude through Amazon Bedrock. It belongs to Capitec and is named Capitec Pulse.